A policy decline is the end of a request to Claude Fable 5.2 (`claude-fable-5-2`) when the caller has arranged nothing else, because the refused request just stops. Developers using the Claude Go SDK who want a different model to serve that request have to opt in to refusal fallbacks. The beta server-side form, `Fallbacks`, is documented only for the Claude API and Claude Models on Google Cloud (Anthropic managed). Other platforms use the client-side middleware in `lib/betafallback`.